**Q: We have outcome targets in the planning workbook Claude created, but no way to follow individual people through the program. What should I ask for?**

Request a participant tracking sheet that connects to the evaluation framework, the part of your toolkit that lists indicators and targets. Claude can design it as a follow-up in the same conversation. A prompt that works:

"Design a participant tracking sheet that connects to the evaluation framework. Include fields for intake data, training progress, certification completion, job placement details, and retention milestones. Add dropdown menus for status tracking and automatic calculations showing progress toward outcome targets."

With those fields, dropdowns and calculations in place, you have measurement set up to show how the program is progressing toward its outcomes.